**Troubleshooting: no resumption token on Google Cloud**

*Applies to Resumable Messages (beta, header `resumption-2026-10-08`), in which a paused response returns a token that a later request uses to continue the turn.*

**Symptom 1: A long request ended at about the half-hour mark and there is nothing to resume from.**

Platform: Claude Models on Google Cloud (Anthropic managed).

The default server timeout, the time the API spends on a single request, is 60 minutes. On this platform a request can end after only 30 minutes. That ending arrives before the default timeout and leaves no resumption token.

To fix it, send the beta header and shorten the timeout with a top-level field:

```json
{
  "server_timeout_minutes": 25
}
```

The field accepts integers from 15 to 60 in general, but only 15 through 29 lets the turn pause ahead of the 30-minute ending here. A request that reaches the server timeout returns a 200 response with `stop_reason: "server_timeout"`, sometimes earlier than the value set. If that response has a token, resume it the same way as a `max_tokens` stop.

**Symptom 2: Requests in a batch job never return a token.**

Platform: Claude Models on Google Cloud (Google managed).

This is expected. A request that runs in a Google Cloud batch prediction job isn't given a resumption token. Batch prediction requests can't send a token either, so a job can't be used to finish a turn that paused elsewhere. Work that depends on resumption has to run outside batch prediction jobs.